**Questions a new engineer asks about Claude Mythos 5.1 safety and cost**

*Does Claude Mythos 5.1 have a system card of its own?*
It shares one. Anthropic publishes a single system card for Claude Fable 5.1 and Claude Mythos 5.1 at https://www.anthropic.com/claude-fable-5-1-mythos-5-1-system-card, and the safety evaluations for Mythos 5.1 are reported there. Mythos 5.1 is the same model as Fable 5.1, offered only to organizations verified through Anthropic's verification programs.

*Is the system card limited to evaluation results?*
No. It has two subjects: the safety evaluations, and the deployment decisions that were made for Fable 5.1 and Mythos 5.1.

*Where are the prices?*
The complete list is on the Claude Platform Pricing page, https://platform.claude.com/docs/en/about-claude/pricing. For Claude Mythos 5.1 the base price is $10 per million tokens (MTok) of input and $50 per MTok of output, the same as Claude Fable 5.1.

*Does that page cover discounts, or only base rates?*
It covers more than base rates. Batch discounts are on it, and so are prompt caching rates. Batch API requests are 50% off on input and output. On Mythos 5.1, a 5-minute cache write costs $12.50 / MTok, a 1-hour cache write costs $20 / MTok, and a cache read costs $0.25 / MTok.

*Can I reuse that cache read rate for another model?*
Look it up for each model, because the rate varies. A cache read is 2.5% of the base input price on Claude Mythos 5.1, Mythos 5.2, Fable 5.1 and Fable 5.2. It is 5% on Claude Opus 5.6, Opus 5.5, Sonnet 5.6 and Sonnet 5.5, and 10% on other models.